Starting a merchant agent on Claude from an empty project is not the only option, and the same holds for a shopping agent. Anthropic offers an open-source blueprint that a developer can build either type of agent from. It is found in the commerce agent guide, one of the in-depth production guides that Anthropic publishes for common Claude use cases.